# Design note: which layer limits the Agent Proxy's cloud identity

Claude Code's self-hosted Agent Proxy can act on sessions' behalf as its own cloud identity. Several controls narrow that access, and each has gaps that another must fill.

**Permissions are the main limit.** On AWS, the identity gets only what sessions' calls need. It can't be allowed to manage VMs, deploy code, or run code in an account where the proxy, its identity, its secrets, a runner, or the orchestrator lives. `AdministratorAccess`, other administrator-level policies, and CloudFormation actions are excluded. So is `iam:PassRole` on sensitive roles: the proxy's, the orchestrator's, and any that can read the proxy's secrets or a proxy, runner, or orchestrator disk. Assuming such a role, or changing code that runs under one, is excluded as well.

**Host lists narrow the destinations.** For Amazon S3, the `identity: aws_credentials` entry in the secrets file names each bucket's own host. Grants are made per bucket and prefix, with S3 Block Public Access left on.

**Path limits miss some objects.** A Claude Tag bundle's path limits check neither the object that an S3 copy reads nor the objects that a batch delete removes. Turning on the `storage` type of block makes the proxy refuse both operations.

**Blocks have their own gaps.** Blocks for dangerous cloud calls come from the `SELF_HOSTED_AGENT_PROXY_BLOCK_DANGEROUS_CLOUD_CALLS` environment variable, set to `all` or to a list of types. They are best effort and off by default. On Google Cloud, most of them don't cover an `identity: gcp_id_token` entry, which adds ID tokens to sessions' requests. For that reason, Google's API hosts stay out of that entry's `allowed_hosts`.